`/design-sync`, the Claude Code command that publishes a React design system to claude.ai, follows a first-run path when the repository has no earlier sync. Claude asks you to confirm a name, creates a new Design System artifact, and gives you the link. Only you can see that artifact until you share it. Because a first-time sync verifies every component, it can take a few hours on a large repository.